**Q: How does claude-for-manufacturing handle a drawing with no rev, or a customer hinting that a new rev is coming?**

Both go on the intake form's missing register, the `missing_register` list for things never stated. Anthropic's claude-for-manufacturing plugin names these two drawing facts for the register when they are absent or in doubt. A drawing with no revision is listed because the quote has to say which revision it is priced to, and nobody can. A change the customer mentions as pending, such as "engineering may open up the bore in the next rev", is recorded as a risk to the revision being quoted, with the customer's words as its source. The contract's reasoning is that a quote priced to a revision about to be replaced is priced to the wrong part.